**Decision guide: when lead-triage lacks its usual data or tools**

The lead-triage skill in Anthropic's Small Business plugin ranks inbound leads for a business owner, normally by pulling them from HubSpot. Its instructions cover several cases in which that normal path does not apply.

**The owner has no HubSpot.** The triage still runs. The owner pastes or uploads the lead list, and either a CSV export or a rough list will do. Scoring and talking points work as they do with HubSpot. The output changes: the ranked call list is returned as chat plus a file, and nothing is written to the CRM.

**HubSpot holds contacts, but none match the filter.** The filter selects contacts with `lifecyclestage` = `Lead` or `MQL` and `hs_lead_status` ≠ `Unqualified`. With zero matches, Claude is told to say why the result is empty and to offer a check of the lifecycle stages actually in use. It must not make up a list.

**The owner wants a tool that is not connected or not named in the skill.** A connector links Claude to an outside tool, and the skill describes the connectors it names as "the tested paths, not a wall." Claude's instruction is to offer `build-connector`. That skill looks in the connector directory first and otherwise connects through Zapier. It never hand-builds against a raw API.

**The new connection now exists.** The tool then takes part in lead-triage like any other optional connector. It gets no extra latitude, because the skill's approval gates, the rules that limit what Claude may do on the owner's behalf, apply to it in the same way.